When a way of using AI works for your business, write it down so that you can repeat it on the next occasion. That record gives you something to rely on other than unexamined faith in the tool. Claude Academy's AI Fluency for Small Businesses course states the principle as "build validated approaches, not blind trust."